`customer-inquiry-intake`, a skill in the Claude for Manufacturing plugin, keeps a missing register for each RFQ (request for quote): a list of fields the customer never stated. Two edge cases belong on it. One is a drawing that has no revision, and the other is a change the customer says is coming. The skill tells Claude to put both on the missing register and also to raise both as questions, which it drafts as sendable text for the estimator to send to the customer.